**What goes between the user's request and the tool output?**

When Claude composes its answer after a tool has run, it should see the complete sequence: what the user wanted, which call Claude made, and what the tool returned. The first and last of these are user-role messages in the Claude Messages API request. The middle one is Claude's previous response, the one containing the `tool_use` block, which the application includes again. A Python program that stored the first reply in `response` supplies it as an assistant message, positioned directly ahead of the `tool_result` message:

```python
{"role": "assistant", "content": response.content}
```